# Comparing Tool Sets in the Postman Connector for Claude

The Postman connector's listing in the Claude marketplace does not give every type of Postman object the same number of tools. Tools are the named operations that the connector offers. This table sets four object types side by side, sorted by the verb that begins each tool name.

| Verb | Collections | Environments | Folders | Workspaces |
|---|---|---|---|---|
| create | `createCollection` | `createEnvironment` | `createFolder` | `createWorkspace` |
| update | `updateCollection` | `updateEnvironment` | `updateFolder` | `updateWorkspace` |
| delete | `deleteCollection` | `deleteEnvironment` | `deleteFolder` | none listed |
| get | `getCollection` | `getEnvironment` | `getFolder` | none listed |
| getAll | `getAllCollections` | `getAllEnvironments` | none listed | none listed |
| Total | 5 | 5 | 4 | 2 |

Collections and environments are the widest sets, at five tools apiece. They are the only two types here with a "getAll" tool, and those two names take a plural noun, while every other name is singular.

Folders come next with four tools. The listing covers create, update, delete and get for folders, and it shows no "getAll" tool for them.

Workspaces have the shortest entry. The listing names two workspace tools, one beginning with "create" and one with "update", and it shows no delete, get or "getAll" tool for workspaces.

Create and update are therefore the only verbs that appear for all four object types. Delete and get appear for three of them, and "getAll" appears for two.